**Could our analysts mine the model's reasoning out of the EFS objects in S3?**

*I heard that Enterprise Frontier Safeguards writes reasoning to our bucket, and we'd love to study it.*

Reasoning is part of what gets written, but your analysts can't read it. With Enterprise Frontier Safeguards (EFS), a beta feature on Claude Platform, the bucket chosen under **Sealed Safety Data storage** receives Sealed Safety Data. That term covers three things: prompts, responses, and model reasoning. All of it is encrypted in Anthropic's format, and owning the bucket doesn't make it readable to your team.

The material intended for your team is separate. Transcripts and Safety Cases go to the location set under **Safety Case and Transcript storage**, an optional workspace setting in the Claude Console.